**Preparing payroll, bills, reorders and taxes with Claude**

Ahead of payday, a small business needs to know the cash will be there, pursue invoices that are overdue, and have the run prepared. The Claude for Small Business plugin does those three things and leaves submission to the owner; the command is `/plan-payroll`. For bills the plugin offers `/pay-the-bills`, for reorders it offers `/restock`, and for quarterly taxes or 1099s it offers `/tax-prep`.